Three engineers on a logistics team each want to open the MCP Inspector web client, the Inspector's browser interface, from a different starting point. Tomás wants to add servers by hand. Wen has just built a server that communicates over stdio and wants to try it at once. Adaeze keeps her server list in a file called `mcp.json`.

One command serves all three, with different arguments:

```bash
npx @modelcontextprotocol/inspector                       # add servers in the UI
npx @modelcontextprotocol/inspector node build/index.js   # with an ad-hoc stdio server
npx @modelcontextprotocol/inspector --catalog ./mcp.json  # with a catalog file
```

Tomás uses the first line. Wen uses the second, passing the command that starts her server as positional arguments. Adaeze uses the third, pointing `--catalog` at her file. None of the lines needs a mode flag, since the web client is the Inspector's default.